A developer who finds two Bedrock names among Claude's platforms may wonder whether only one of them can return supporting passages from documents. Neither is left out. The platform named Amazon Bedrock (bedrock-runtime) is listed separately from the one named Amazon Bedrock, and each offers passage-linked answers through the Messages API with all models. The feature to enable on the `document` block in either case is citations.